A regional broadband provider runs a support assistant on the Claude API and owns one large IPv6 block, a `/29`. Its network lead wants only that block, plus some IPv4 space, to be able to use the company's API keys, and plans to enter it as a single line.

IP allowlisting, in beta, fits the goal: Anthropic denies any covered request whose public IP address isn't on the organization's list. The single line won't work, though. A CIDR range can be no broader than `/32` for IPv6 or `/8` for IPv4, so the `/29` is too wide and has to be entered as eight `/32` ranges.

Splitting costs little here, because the list holds up to 1,000 entries. An entry is either one address or one range, so eight IPv6 ranges and a handful of IPv4 ranges leave most of that capacity free.